Three parameters of a Messages request are read by the Anthropic Java SDK itself ahead of sending: `model`, `maxTokens` and a non-null `thinking`. For that reason, Java code can't push an undocumented or unsupported value into them by passing a `JsonValue`, the SDK's wrapper for arbitrary JSON, to the builder method. An attempt to do so makes both `create()` and `createStreaming()` fail with an `AnthropicInvalidDataException`.